**Q: Does Claude for PowerPoint make slides one at a time, or can it work on more than one?**

It can work on more than one. Anthropic's changelog on claude.com announced that Claude for PowerPoint now builds slides in parallel, which means that it builds several slides at once. The benefit, according to Anthropic, is speed: you get a full deck back sooner. The changelog entry carries the title "Claude for PowerPoint now builds slides in parallel" and sums up the change in one sentence: "Claude for PowerPoint now builds several slides at once, for faster decks."